Marta maintains an internal HTTP gateway at an insurance broker, and the gateway strips any header that is not on an allow list. A colleague's cleanup job, which removes old Claude Managed Agents sessions, will go through it, and she has to decide which Anthropic-specific headers to let pass.

The job calls the beta Delete Session endpoint of the Claude API, `DELETE /v1/sessions/{session_id}`, which permanently deletes a session. That endpoint accepts three headers, all marked optional:

- `anthropic-version`, a string
- `anthropic-beta`, an array of `AnthropicBeta` values
- `anthropic-workspace-id`, a string

Marta adds all three names to her list. The example request against `api.anthropic.com` uses two of them, `anthropic-version: 2026-10-21` and `anthropic-beta: managed-agents-2026-04-01`, along with an `Authorization` header carrying the API key, which she also lets through. The Claude Platform on AWS example additionally sends `anthropic-workspace-id`.